**The Zoom plugin's complete navigation example**

The complete navigation example in the partner-built Zoom plugin walks down the singleton hierarchy of the Zoom Video SDK for Linux until it subscribes to a remote user's video. Level 1 creates the SDK object, initializes it and joins the session. Level 2A fetches the session info, Level 3 lists the remote users, and Level 4 takes the first remote user's video pipe and subscribes at 720P.

```cpp
// Level 1
IZoomVideoSDK* sdk = CreateZoomVideoSDKObj();
sdk->initialize(init_params);
sdk->joinSession(session_context);

// Level 2A
IZoomVideoSDKSession* session = sdk->getSessionInfo();

// Level 3
IVideoSDKVector<IZoomVideoSDKUser*>* remote = session->getRemoteUsers();

// Level 4
IZoomVideoSDKUser* remoteUser = remote->GetItem(0);
IZoomVideoSDKRawDataPipe* videoPipe = remoteUser->GetVideoPipe();
videoPipe->subscribe(ZoomVideoSDKResolution_720P, videoDelegate);
```